**Finding the name of a Claude Code status line to redraw**

During a turn, Claude Code shows an animated line while Claude works, a live progress line for a running tool, and a final line that closes the turn. A mod reaches these by filtering its `ui.render` hook on the render sites `Spinner`, `ToolProgress` and `TurnDuration`, in that order. Three more sit in fixed parts of the screen. Under the logo, the status lines are `InfoNotice`. The footer's mode labels are `SessionMode`, and the hint beneath the prompt is `PromptHint`.